Four write routes exist under `/v1/skills` on Claude Platform on AWS, and denying the `aws-external-anthropic:Create*` and `aws-external-anthropic:Delete*` wildcards closes just two of them: `POST /v1/skills` (`CreateSkill`) and `DELETE /v1/skills/{id}` (`DeleteSkill`). Two remain open:

```text
POST /v1/skills/{id}/versions
DELETE /v1/skills/{id}/versions/{version}
```

These create and delete individual skill versions, and their IAM action begins with neither `Create` nor `Delete`. Closing all four routes takes a third deny, on `UpdateSkill`.